Tired of opening state websites by hand each morning, a law firm librarian wants to know whether the top legal offices in Texas and Washington publish something she can subscribe to.

Both do, according to the source catalog for the reg-feed-watcher skill in Anthropic's claude-for-legal regulatory-legal plugin, whose URLs were verified as of May 2026. The Texas Attorney General's news releases come as an RSS feed of press releases, with no authentication:

```
https://www2.texasattorneygeneral.gov/feeds/feeds.php?feed=pr
```

More Texas feeds are listed on `www2.texasattorneygeneral.gov/agency/feeds`.

Washington works a little differently. The Washington Attorney General's page at `https://www.atg.wa.gov/news` carries an RSS option, with separate feeds for news, AGO opinions and consumer alerts. She subscribes to each one from the page itself. The catalog warns that feed URLs change, so she should verify an address again if it stops returning results.